# Troubleshooting: reading the result of a Delete Workspace Member call

**Applies to:** the Claude API's Delete Workspace Member endpoint, a beta organization endpoint that removes a user from a workspace through `DELETE /v1/organizations/workspaces/{workspace_id}/members/{user_id}`.

**Symptom: the call came back with HTTP status 403.**
Look inside the response body before deciding what happened. The endpoint has one error code of its own, `sandbox_egress_restricted`, which arrives with status 403. It is found at the nested location `error.details.error_code`. A handler that inspects only the status line never sees that value, so parse the JSON body and read the field.

**Symptom: the call failed, and the code is not `sandbox_egress_restricted`.**
Any Claude API method can also return the API's general HTTP errors, and Delete Workspace Member is no exception. Error handling for this call needs a branch for failures other than the endpoint-specific code.

**Symptom: you cannot tell whether the removal succeeded.**
A successful call returns an object with three fields:

- `type` names the kind of object that was deleted.
- `user_id` is a string.
- `workspace_id` is a string.

For Workspace Members, `type` never varies. It is always `"workspace_member_deleted"`, which makes it a dependable value to check. After confirming it, compare the returned `user_id` and `workspace_id` with the IDs that you placed in the request path to verify that the response concerns the membership you meant to remove.